After a week of running a research agent over a folder of market reports, a consultant finds the results uneven and does not know where to begin improving them. Anthropic's September 29, 2025 article on the Claude Agent SDK recommends testing an agent after going through the agent loop (gather context, take action, verify work) a few times, to make sure it is well-equipped for its tasks. It says the best way to improve an agent is to look carefully at its output, especially the cases where it fails. The article also advises putting yourself in the agent's shoes and asking, "does it have the right tools for the job?" For the consultant, that means reading the weak reports closely, tracing where each went wrong, and asking whether the agent had what it needed at that point.